The free wins among Claude API cost levers are five: prompt caching, input-token hygiene, loop hygiene, output-token hygiene and batch processing. Input-token hygiene includes a prompt audit, which reviews prompts, skills and tool descriptions. What the five have in common is that each lowers the amount paid without lowering output quality, and for that reason they are applied ahead of any lever that exchanges cost for intelligence.